**We have one Enterprise Admin API key with `write:members` at head office. Surely that also signs out people in our subsidiary's linked Claude Enterprise organization?**

It doesn't. A `write:members` key works only in the organization where it was created, so the subsidiary and every other linked organization needs a key of its own for the Admin API's beta sign-out endpoint, `POST /v1/organizations/users/{user_id}/sign_out`. The primary owner of each organization is the person who creates that key.

Have the keys made before an incident occurs. When asking for them, request `write:members`, and add `read:members` if the same key will look members up by email address to find the `id` that the sign-out call requires.